Leaving out the user profile ID is required when a company registers its own bucket in preparation for offering Enterprise Frontier Safeguards (EFS) on Claude Platform. A company that has opted for a customer-managed key goes only as far as creation and validation at this stage, without attaching it. Both rules apply to connecting the bucket, step 3 of setup, through the Admin API.